**Is there a retention setting somewhere on Claude Platform for memory tool files? I've been hunting for a "delete after N days" option.**

Retention for those files is decided in your own code. The Claude memory tool uses client-side memory storage, and its zero data retention (ZDR) details say exactly that: you control data retention. Claude only requests operations on files under `/memories`, while your application runs them and keeps the data on infrastructure you choose.

A "delete after N days" rule is therefore something your handler or a cleanup job implements. A recommended practice is to periodically remove memory files that haven't been accessed in a long time. Holding the files yourself does not lift the model condition on ZDR: the memory tool is ZDR eligible, and restrictions still apply to Covered Models.